# Troubleshooting: a federation issuer update fails

This entry covers the Claude API's beta endpoint `POST /v1/organizations/federation_issuers/{federation_issuer_id}`, which updates a federation issuer, meaning an external OIDC identity provider that your organization trusts.

**The credential is refused.** Check what kind of credential you sent. Admin API keys do not work on this endpoint. It takes an OAuth access token scoped `org:admin`, which comes either from `ant auth login --scope org:admin` or from a workload identity federation rule.

**The token has `org:admin`, but this particular issuer will not update.** Look at the federation rules that the issuer backs. When one of them has a scope other than `workspace:developer` or `workspace:inference`, you may need a Console session to make the change.

**HTTP 400 on an old issuer.** See whether the issuer has been archived. An archived issuer cannot be updated, and the attempt returns 400. The fix is to create a new issuer.

**HTTP 409 after a rename.** Another issuer in the organization already uses that `name`. The field is a slug identifier that must be unique within the organization, so pick an unused value. A valid slug consists of lowercase letters, digits and hyphens and is 1 to 255 characters long, like `github-actions`.

**HTTP 403.** Inspect `error.details.error_code` in the response body. The endpoint has one specific code, `sandbox_egress_restricted`, which arrives with status 403.

**Any other status.** Like every method of the Claude API, this one can also return the general HTTP errors, so a failure may match none of the cases above.